"Let's hold off on quarantining anything until engineering tells us why these failed," a production manager suggests. The investigation could take a while, and meanwhile suspect parts keep moving through the plant and out the door.

Claude for Manufacturing, Anthropic's plugin for plant work, takes the opposite position in its `ncr-writeup` skill for nonconformance reports. Containment, the work of finding and stopping suspect parts, happens before anyone knows the root cause. The skill's guidance says the point is "to stop the bleeding, not to explain it," and that a containment plan that waits on a diagnosis is not containment. Under that guidance the manager sets the suspect scope, holds the parts now, and lets the explanation come afterward.